Preparing for an investment committee, a credit analyst needs more than the headline sales number: she wants to see where sales came from, whether profitability is moving, and what management now expects. The key metrics analysis in the earnings command of the equity-research plugin, part of Anthropic's anthropics/financial-services repository, addresses those questions in four items. Claude is told to break revenue down by segment and geography; to track margin trends at the gross, operating and net levels; to state whether guidance, the company's own outlook, was raised, maintained or lowered; and to provide updated forward estimates. In the report these findings feed pages 4-5, which hold margin analysis, a full-year guidance comparison and updated quarterly estimates.